Omar's MCP server is supposed to offer Claude six sets of lab-equipment instructions, but only five seem usable. He added the server to Claude Code under the name `docs`, started with `claude --debug=mcp`, and needs to see what actually arrived.

The `/mcp` command in Claude Code shows whether a server's skills, served through the MCP Skills extension, came through. At the Claude Code prompt, Omar enters `/mcp` and selects **docs**. He looks for two things: **Protocol** 2026-07-28, the MCP revision that a server must serve for skills, and **View skills**.

For the missing sixth skill he reads the debug log, which names dropped entries. He then compares that entry with the rules for `skills/list`. For example, `frontmatter.name` must match the last folder in the entry's `uri`. Skills from a directly added server need Claude Code v2.1.331 or later.